Forwarding a browser's request unchanged from your back end to the Claude API makes the API handle it as a browser request. The forwarded copy still carries the `Origin` header that the browser added, so the `anthropic-dangerous-direct-browser-access` header rule applies to it, as does any organization or workspace block on browser requests. Have the back end build a new request to the Claude API instead.